**Three Ways to Get Visuals from the Zebra BI Plugin: A Comparison**

The Zebra BI plugin for Claude bundles skills with the Zebra BI MCP connector, which connects to mcp.zebrabi.com. Three of those skills turn data into visuals, and its marketplace listing describes a different starting point and result for each. All three follow IBCS, the style or notation used for Zebra BI visuals.

| Skill | Starts from | Produces |
|---|---|---|
| chart-from-data | Business figures | An interactive IBCS-style Zebra BI chart or table |
| excel-visual | The data selected in Excel | A Zebra BI chart or table in IBCS notation |
| data-story | A dataset | An IBCS data story told in the conversation |

The chart-from-data skill draws its chart or table with the `render_visual` tool. Its intended use is presenting findings from business data such as sales, costs, budgets or KPIs (key performance indicators).

By contrast, excel-visual begins with whatever has been selected in Excel, and its description centres on comparison. It sets actuals against the previous year, a plan or a forecast. The variances, meaning the differences between the actuals and that reference, are marked in green and red.

The largest output of the three comes from data-story. Where the other two yield a chart or table, this skill yields a narrative with three parts: one key message, supporting messages, and one Zebra BI dashboard with a chart for each.